Rather than create fresh infrastructure, a developer at an aquarium wants to recycle an Amazon S3 bucket that was unlinked from Claude last season. He assumes that unlinking left it blank.

It didn't. For Enterprise Frontier Safeguards (EFS, beta) customer-owned storage on Claude Platform, deleting a storage destination ends Anthropic's use of the bucket and removes nothing from it. Transcripts, Safety Cases, and the team's responses may all still be inside. Anyone who has access to both the bucket and its key is able to read them.

Before the bucket is used for customer-owned storage again, by his team or anyone else, it has to be emptied. The bucket keeps versions, so emptying includes the earlier file versions and not just the current files shown in a listing.